An equity analyst is thinking about service businesses where each added customer brings more work done by hand, and she wants an executive's view on whether AI changes that pattern. Jessica Zoob, Chief Executive Officer of Morgan Stanley Fund Services, a hedge fund administrator, addressed it in Anthropic's December 18, 2026 article. "AI agents have the potential to fundamentally change the economics of fund administration," Zoob said. Her reasoning was that every new client and layer of complexity has historically meant more manual work. With Claude, she said, the business "can start to break that link" by absorbing complexity into its workflows, so it can grow with clients and serve them better and faster. Zoob framed this as potential and a start.